If giving feedback on an agent's output takes too much effort, people won't give it, and the skill file that guides the agent can't be improved. Zach Lloyd sums up the remedy as "Low friction is what keeps signal flowing." Feedback should be collected automatically, without a separate submission step, in places people already use, like a comment on an issue or pull request. This is one of the tips from Lloyd's team at Warp for building self-improving agents.